An application that runs its own retry loop around Claude API calls may prefer that the Anthropic Go SDK report the first failure instead of quietly trying up to two more times, which is what it does by default. The change belongs at client construction, so that it covers all requests. Set the maximum retry count to zero through `option.WithMaxRetries`:

```go
client := anthropic.NewClient(option.WithMaxRetries(0))
```